**Q: Reviewing a colleague's pull request, and I can't tell what this Claude MCP connector config ends up doing. Can someone walk me through it?**

```json
{
  "type": "mcp_toolset",
  "mcp_server_name": "google-calendar-mcp",
  "default_config": {"enabled": false, "defer_loading": true},
  "configs": {
    "search_events": {"enabled": true, "defer_loading": false},
    "list_events": {"enabled": true}
  }
}
```

This toolset for the beta MCP connector combines an allowlist with deferred loading, where a deferred tool's description isn't sent to the model initially. The baseline is off and deferred. `search_events` overrides both fields, so it is enabled and not deferred. `list_events` overrides only `enabled`, so it is on and keeps `defer_loading: true` from `default_config`. Every other tool on the server is disabled. Deferred loading is used with the tool search tool.